Admins looking for the Entity ID, Reply URL (ACS URL), or SCIM provisioning credentials for connecting Claude to Microsoft Entra ID do not get them by contacting Support. Console organizations go to platform.claude.com/settings/identity, while Team and Enterprise plans go to claude.ai/admin-settings/identity. Starting single sign-on (SSO) setup on that Identity and access page opens the WorkOS setup flow, which provides the values and should stay open alongside the Entra Admin Center during configuration.